A market-research service emails customers "Your report is ready" as soon as its agent appears to stop working. Lately some customers open the link and find half a report. The developer's check is a simple loop that polls the status and fires the email at the first sign of quiet.

The loop reads too much into one value. In Claude Managed Agents (beta), a session's `idle` status means that the agent is waiting for input, such as a user message or a tool confirmation. A session can be `idle` while a workflow run is still open, so `idle` alone doesn't mean that the work is done.

Her completion logic needs a second condition. Seeing `idle` is the first step, and before sending the email she must also establish that no workflow run remains open on the session. An open run means the report may still be unfinished.